Volunteers at an animal rescue charity used a claude.ai project to prepare an adoption drive, and its sessions published a few artifacts, including an event schedule. After the drive, the charity's developer removed the project and expected the outdated schedule to vanish. It was still there.

This matches how Delete project works in the Compliance API, which is available only to Claude Enterprise organizations. For a project in the new projects experience, the call deletes the project with its remote sessions, attachments, and the memory Claude keeps for it, though some sessions can be left. Artifacts that the sessions published are not part of the delete. They remain after the project is gone.

A cleanup tool should treat published artifacts as a separate item and avoid reporting them as removed because the project delete returned 200.